**How do I get out of my employer's admin-console organization in Claude Desktop, and will I lose anything?**

Open the account menu and choose either **Log out** or a different organization, then sign in to Claude again. Claude Desktop restarts whenever you move into or out of an organization that uses the Enterprise Admin Console, so expect a restart in both directions. Leaving has one more effect: it ends your in-app sign-in to that organization's inference provider, which is the service the app sends model requests to. That provider sign-in does not carry over once you've left.